# How to Start an Import in Claude Desktop on 3P

These steps are for a user of Claude Desktop on third-party (3P) who wants to bring in claude.ai history or earlier local sessions.

**Check three things first.**

- Claude Desktop is installed and running in third-party mode.
- Your administrator has turned import on. The wizard is off by default and becomes available when the managed configuration sets `claudeAiImport` with `enabled` set to `true`. If Settings has no **Import & export** page, or the page lacks an **Import…** button and says import is turned off, this hasn't been done yet.
- If your history lives in a claude.ai Team or Enterprise workspace, an owner of that workspace has enabled member data export. It starts out off, and a HIPAA-ready organization can't turn it on. A personal claude.ai account can always export.

**Open the wizard.** Go to **Settings > Import & export** and click **Import…**. The **Import from Claude** wizard opens.

There is also a shortcut. When the app finds earlier Claude sessions on your computer that you haven't imported, a new chat or task displays a **Pick up where you left off** prompt. Clicking **Start import** there takes you to **Settings > Import & export**. You won't see the prompt if your administrator has set `bannerBehavior` to `off` under `claudeAiImport`.

**Work through the steps.** Use **Chats** for your claude.ai export, **Claude & Code** for sessions stored locally on this machine, and then **Review**. Skip whichever you don't need. If a project you import shares its name with one you already have, a **Duplicates** step follows the import; otherwise that fourth step never appears.